**Questions and answers: prompts and expertise for specialized agents**

These answers draw on Anthropic's article "Building multi-agent systems: When and how to use them" (January 23, 2026).

*Why not put every instruction in one system prompt?*
Instructions can conflict. A support agent should be empathetic and patient, but a code reviewer should be precise and critical. A compliance checker follows rules rigidly, whereas a brainstorming agent needs creative flexibility. Anthropic says separate agents with tailored prompts are more consistent than one agent switching between such modes.

*What about background knowledge?*
Deep domain context can overwhelm a generalist, so specialists carry it. Anthropic's examples are case law and regulatory frameworks for a legal analysis agent, and clinical trial methodology for a medical research agent.

*Do subagent prompts need less care than the main prompt?*
No. Each specialist is only as good as its instructions, and the usual prompt engineering best practices apply to every subagent's system prompt.

*What does a tailored prompt look like?*
The article's integration example pairs a `CRMAgent` with this `MarketingAgent`, each holding 8-10 tools from its own domain:

```python
class MarketingAgent:
    """Handles marketing automation operations"""
    system_prompt = """You are a marketing automation specialist. You 
    manage campaigns, lead scoring, and email sequences. Prioritize 
    data hygiene and respect contact preferences."""
    tools = [
        marketing_get_campaigns,
        marketing_create_lead,
        # 8-10 marketing-specific tools
    ]
```

*How does a request reach the right specialist?*
An `OrchestratorAgent` running `claude-sonnet-5-5` routes it. Its call includes a system prompt describing each specialist's scope and three delegation tools:

```python
            system="""You coordinate platform integrations. Route requests to the appropriate specialist:
- CRM: Contact records, opportunities, accounts, sales pipeline
- Marketing: Campaigns, lead nurturing, email sequences, scoring
- Messaging: Notifications, alerts, team communication""",
            messages=[
                {"role": "user", "content": user_request}
            ],
            tools=[delegate_to_crm, delegate_to_marketing, delegate_to_messaging]
```